# The Search-Strategies Reference in the cowork-plugin-customizer Skill

Anthropic's knowledge-work-plugins repository on GitHub hosts plugins built for Claude Cowork and also compatible with Claude Code. One of them, cowork-plugin-management, contains a skill named cowork-plugin-customizer. Among that skill's reference files is `search-strategies.md`, titled "Knowledge MCP Search Strategies". Its stated purpose is to give query patterns for gathering organizational context during plugin customization.

The searches fall into two families. The first looks for the names of the tools an organization uses, and it has six categories: source control, project management, chat, analytics, design and CRM. The second looks for what the reference calls organization values, meaning details particular to one company. It has three categories: workspace/project IDs, team conventions, and channel/team names. Each category pairs something to search for with a kind of evidence to look for in the results.

These searches depend on knowledge MCPs, the MCP connections through which Claude looks up an organization's context. The reference also covers the case where none are configured. Claude is told to skip automatic discovery and proceed directly to AskUserQuestion, which puts questions with options to the user, and to do so for all categories.

One note governs how those questions are written. According to the reference, AskUserQuestion always includes a Skip button and a free-text input box for custom answers. For that reason it tells Claude not to include `None` or `Other` among the options.